The full eval report viewer of the claude-api skill, `build-report.mjs`, comes with prebuilt rendering for artifacts that eval cases consume or produce. These include input PDFs and images, computer-use screenshots, generated HTML, SVG and plots, and files the model wrote. The eval runner only has to fill the attachment slot. The lite report from `build-report-lite.mjs` renders none of these artifacts: it links the trace file, and the user opens the referenced paths directly.